A grocery wholesaler already has a connector for its supplier-catalog MCP server, and the Owner keeps looking through it for somewhere to type the sign-in URLs that the developer sent. The identity provider is private and was just routed through the MCP tunnel in Claude Enterprise.

**Tunnel OAuth configuration** needs a new connector and is turned on while adding it. The Owner works in claude.ai:

1. Remove the existing connector in **Organization settings > Connectors**. Each member then has to connect again.
2. Click **Add** or **Add connector**, select the custom connector option, and pick **Web** if asked for a type.
3. Enter the connector URL, name, and authentication settings.
4. Open **Advanced** if the dialog has it. With OAuth as the **Sign-in method**, turn on **Tunnel OAuth configuration** under **OAuth client**.
5. Enter the values, which can't be changed later, and any client ID, then click **Add**.